The merger-model skill in Anthropic's anthropics/financial-services repository includes a sources and uses table at Step 3, showing where a deal's funding comes from and where it goes. Three sources are listed: new debt, cash on hand and new equity issued. Four uses sit opposite them: equity purchase price, refinancing of target debt, transaction fees and financing fees. Each side has a dollar column and ends in a total.